**Check each tunnel: the two conditions after archiving**

"Check each tunnel" is required before continuing, after a compromised Claude Enterprise MCP tunnel is archived, in two cases. First, an Owner's account could also be compromised; secure that account before anything else. Second, a cluster or host could be exposed, and the tunnel's page showed "Use connect tokens for this tunnel" or a **Beta token**. In that second case, a tunnel on a release before 3.0.0 needs its check requested from the Anthropic account team, and no certificate is revoked until then.